An IT manager at a hotel group set up an alert for whenever an exception for a flagged plugin ends. One arrived weeks after a fresh scan had already replaced the scan he had allowed, and he suspected a bug.

The delay is how the Claude Compliance API activity `claude_plugin_security_scan_override_updated` behaves on `GET /v1/compliance/activities`. Its `revocation_reason` is `admin` when an administrator revoked the allowance. It is `superseded` when the system revoked it because a newer completed scan replaced the allowed one, or the allowed scan was no longer on record. It is `unspecified` when the event records an allowance rather than a revocation. The system records a `superseded` revocation only when an administrator next allows or revokes on that version, so the event can come long after the allowance stopped applying, or not at all. His alert can't treat the absence of a revocation as proof that an allowance still applies.